Claude Fable 5 can be steered away from overplanning on ambiguous tasks with one paragraph of instructions. The paragraph asks for action once information suffices, rules out repeating settled facts or decisions, and asks for a recommendation in place of a full survey. Its last sentence exempts thinking blocks from these limits.

```text
When you have enough information to act, act. Do not re-derive facts already established in the conversation, re-litigate a decision the user has already made, or narrate options you will not pursue in user-facing messages. If you are weighing a choice, give a recommendation, not an exhaustive survey. This does not apply to thinking blocks.
```